Porting a deployment into her team's own template, an engineer at an airport-parking operator finds that the template offers one shared volume for all containers. Accepting it would give every service the same folder of secrets.

Her deployment is a Claude Enterprise MCP tunnel on Docker Compose, and its proxy (`mcp-proxy`) must not read the certificate authority (CA) key or the connect token, the token that a tunnel client connects with. The reference Compose file enforces this by bind-mounting exactly three files into the proxy: its config, its certificate and its key.

```yaml
    volumes:
      - {type: bind, source: ./config/mcp-proxy.yaml, target: /etc/mcp-gateway/config.yaml, read_only: true, bind: {create_host_path: false}}
      - {type: bind, source: ./data/tls.crt, target: /data/tls.crt, read_only: true, bind: {create_host_path: false}}
      - {type: bind, source: ./data/tls.key, target: /data/tls.key, read_only: true, bind: {create_host_path: false}}
```

She keeps these per-file mounts and doesn't mount `./data` as a whole into `mcp-proxy`.